**Q: I have a client meeting coming up. The portfolio-rebalance-review skill in Claude for Financial Advisors will put an agenda and talking points in the review if I ask, won't it?**

That is another skill's job. When a request is meeting-shaped, such as an agenda, talking points or what's changed since you last met, the portfolio-rebalance-review skill tells Claude to cover what you asked of the portfolio and offer /pre-meeting for the meeting itself. It is not to build an agenda or talking points into the review. The reasoning is that an advisor getting ready for a client meeting wants the prep doc. In Anthropic's plugin, /pre-meeting builds that client review prep doc, which includes an agenda and talking points.